A user who asks for a TRES Finance ledger link to a specific transaction hash within a date range will not get the date restriction, since the dashboard disregards date filters once a hash is present. The tres-ledger-link skill, which belongs to the TRES Finance plugin for Claude Code, has Claude flag this to the user whenever a date appears in such a request. The parameter that triggers this behavior is `transactionHash`.